Jun works on a mobile game's backend and has forty functions with inconsistent error handling. He wants an agent to study each one and rewrite it in place, but he plans to run the builds himself and has no use for an agent that executes terminal commands.

The Claude Agent SDK tool set `Read`, `Edit` and `Glob` matches this job, since it lets an agent analyze and modify code. It leaves out `Bash`, the tool for running terminal commands.

To keep the agent's built-in tools to these three, Jun passes the set as the `tools` option in either the Python or the TypeScript SDK. Putting them in `allowedTools` (Python `allowed_tools`) would only pre-approve them and leave other tools callable, subject to the permission mode. If he also wants file changes approved automatically, he sets the permission mode to `acceptEdits`.